**What background compaction is**

A long conversation with the Claude API eventually approaches the limit of the context window. On-demand compaction addresses this: the application sends a compaction request containing its history, receives a compaction block that summarizes those messages, and continues from the block. In the ordinary compaction loop, the application waits for that response before the conversation goes on.

Background compaction, often called async compaction, removes the wait. The summary is requested while the conversation carries on with its full history, and the returned block is swapped in once it arrives. The compaction request is thereby taken off the conversation's path.

Only two things differ from the ordinary loop. First, the request runs alongside the conversation, which continues on the unshortened history. Second, the swap is deferred until the block is in hand. Everything else carries over: the request has the same form, the block is the same, and the rules for continuing from a summary and for handling a missing summary or an error are unchanged.

The feature is in beta and is enabled with the beta header `compact-2026-09-04`. In the Python SDK that means passing `betas=["compact-2026-09-04"]` to `client.beta.messages.create`. The beta is offered on the Claude API, Amazon Bedrock, Claude Platform on AWS, Claude Models on Google Cloud (Google managed) and Microsoft Foundry. Amazon Bedrock's `bedrock-runtime` offers it through the InvokeModel API, where the beta is sent in the request body.

Running the request in parallel has a cost to plan for. A compaction request is counted against rate limits in the same way as any other request, and for as long as it runs the application has two requests open.